**Why a measured latency search on the Claude API runs in stages**

A measured latency search compares many possible speed improvements to a Claude API workload on an eval, a fixed set of tasks that scores the workload's output. The individual changes under consideration are called levers. Caching is one, and so are the choice of model, the effort level and the thinking setting.

The method suits a team only when three conditions hold together. The project needs an eval that covers the workload in question. The team must want many changes weighed against one another. Someone must also have approved a budget for measuring, or be on the point of doing so. If any of the three is missing, trying a single change at a time is the better approach.

Testing every lever against every other lever sounds thorough, but no real eval makes that full cross affordable. The search therefore proceeds stage by stage and handles each workload separately.

Its opening stages involve no candidate changes at all. First comes agreement on the plan: which levers are in, which are out and for what reason, the budget, and the cost limit. Next the baseline, meaning the current setup, is run. Five decision rules are then written down, and the plan is priced with the final re-run held back.

Measurement of candidates begins with caching. After that, model, effort and thinking are swept together, and each combination of those three settings is known as a configuration. Later stages build on whichever configurations come out best.